**Q: I assume the agent hand-writes the TypeScript types in Canopy's shared package. Is that how the build plan has it?**

No. The Canopy build plan, from Anthropic's archived riv2025-long-horizon-coding-agent-demo repository, says the types in shared/src/types.ts come from `z.infer<>`, which derives them from the Zod schemas, and are "NEVER manually written."

The schemas sit in shared/src/schemas/: common.ts, project.ts, issue.ts, sprint.ts, board.ts, comment.ts and search.ts, plus an index.ts that re-exports them. Next to that folder, endpoints.ts is a route map listing each method, path and request/response schema. The plan supplies the schema code itself and tells the agent to write those exact schemas as its first coding step, Phase 1.